A marketing agency's campaign tool customizes its lead agent for each client when a session starts. The lead picks up the per-client changes, but the stored copywriter agent it delegates to behaves exactly as before, and the developer expects the changes to flow down.

That outcome is how Claude Managed Agents (beta) works. Creating a session with `agent_with_overrides` overrides agent configuration for that session. In a multiagent session, those overrides apply only to the coordinator, the agent that delegates, and to its `self` copies, spawned through the `{"type": "self"}` roster entry. Roster agents referenced by ID always use their own as-created configuration, and overrides do not propagate to them.

The copywriter is listed by ID, so it keeps its own setup. Work that must carry the session's overrides can go to a `self` copy. Client details the copywriter needs can travel in the task the coordinator sends, since subagents see none of the coordinator's conversation.